**Can I stand up one Anthropic Computer Use Demo container and share it among several people at once?**

No. The README of the Anthropic Computer Use Demo in anthropics/claude-quickstarts says the components are weakly separated. The agent loop runs inside the same container that Claude is controlling, it can only be used by one session at a time, and it must be restarted or reset between sessions if necessary.

The README describes the demo as a deliberately minimal, containerized reference. Its job is to show the essential agent loop running against a Linux desktop in Docker with X11 and VNC.